**Q: My Claude Code self-hosted runner logged `could not read context source`. That's the permissions warning, so I need to fix git credentials, right?**

You're thinking of a similar line, `could not access context source`, which names an access refusal. The line `could not read context source` has other causes: the git host kept answering HTTP `429`, or a wrapper you installed as `git` kept exiting with code `75`. The runner skipped that repository. To retry, start a new session; the runner also tries the repository again whenever this session starts on a runner. With no `checkout` hook, a read-only repository can be skipped this way unless it's first among the session's repositories, and before v2.1.311 the start failed. Self-hosted environments are in public beta on Team and Enterprise plans.